Attaching a customer-managed key to a Claude workspace does not supply the key for your Sealed Safety Data bucket on Amazon S3. Encrypting what Anthropic writes to that bucket is the job of a different key, set as the bucket's default encryption. You create this KMS key alongside the bucket when setting up customer-owned storage for Enterprise Frontier Safeguards (EFS), which is in beta.